**Worked example: tracing an imperfect settings file through the plugin-settings script**

The parsing-techniques reference in the plugin-settings skill (part of Anthropic's plugin-dev toolkit for Claude Code) has a complete bash script that loads a plugin's settings. Suppose `.claude/my-plugin.local.md`, whose path the script keeps in `SETTINGS_FILE`, contains this YAML frontmatter:

```markdown
---
enabled: false
mode:
max_size: large
---
```

Because the file exists, the script first captures the lines between the `---` markers, once, into a variable:

```bash
FRONTMATTER=$(sed -n '/^---$/,/^---$/{ /^---$/d; p; }' "$SETTINGS_FILE")
```

Every field is then read from `$FRONTMATTER`. The first extraction returns `false`:

```bash
ENABLED=$(echo "$FRONTMATTER" | grep '^enabled:' | sed 's/enabled: *//')
```

Right after each extraction comes a bash default expansion, which fills in a value only when the variable is empty. `ENABLED=${ENABLED:-true}` leaves `false` alone. The `mode:` line has nothing after the colon, so `MODE=${MODE:-standard}` sets it to `standard`. `MAX_SIZE=${MAX_SIZE:-1000000}` leaves `large` in place, since it is not empty.

Validation follows. The value `false` is one of the two accepted values for `enabled`, so no warning appears for it. The value `large` fails the regex `^[0-9]+$`, so the script writes a warning reading "Invalid max_size, using default" to stderr with `>&2` and resets `MAX_SIZE` to `1000000`. It recovers rather than exiting, and an `enabled` value other than `true` or `false` would likewise be warned about and reset to `true`.

Finally the script reaches its quick exit for a disabled plugin:

```bash
if [[ "$ENABLED" != "true" ]]; then
  exit 0
fi
```

`ENABLED` is `false`, so the run ends here with status 0, after one warning and before any mode-specific logic.